**Decision guide: stay on Claude Opus 4.8 or move to the current lineup?**

Claude Opus 4.8 remains available as a legacy model and will not be retired before May 28, 2027. Anthropic points its users toward Claude Opus 5.6 as the migration to consider. Context size and synchronous output length do not separate the candidates: all the models below offer a 1M-token context window and 128K max output. Prices are input / output per million tokens, effort defaults are those of the Claude API, and "cutoff" means the reliable knowledge cutoff.

**To stay in the Opus family,** look at Claude Opus 5.6. It costs $4 / $20 against $5 / $25 for Claude Opus 4.8, and its cutoff is October 2026 rather than January 2026. Expect two differences in settings: its adaptive thinking (the model choosing how much to think) is always on, and its default effort is `medium`, where Claude Opus 4.8 defaults to `high`.

**For an October 2026 cutoff at a lower price,** consider Claude Sonnet 5.6 at $2 / $10. It also has always-on adaptive thinking and a `medium` default effort.

**For the lowest listed price,** Claude Haiku 5.5 starts from $0.10 / $0.50. It uses adaptive thinking, defaults to `medium` effort and has a June 2026 cutoff.

**For a current model whose default effort is `high`,** the option is Claude Fable 5.2. At $8 / $40 it costs more than Claude Opus 4.8. Its adaptive thinking is always on, and its cutoff is June 2026.